**Q: Snoozing, adding a note, combining duplicates: which PagerDuty API calls?**

Each has its own path under the incident, according to the pagerduty-api reference in Anthropic's claude-tag-plugins repository. To snooze, send `POST /incidents/{id}/snooze` with a duration in seconds:

```
{"duration":<seconds>}
```

To add a note, send `POST /incidents/{id}/notes`:

```json
{"note":{"content":"..."}}
```

Both of those calls require the `From:` header, and notes can also be read with a GET on the same path. To combine incidents, send `PUT /incidents/{id}/merge`. The incidents listed in `source_incidents`, each of type `incident_reference`, are merged into the incident named by `{id}`:

```json
{"source_incidents":[{"id":"...","type":"incident_reference"}]}
```